**Preventing a sandbox from ever removing stored memories**

To let a self-hosted Claude Managed Agents (beta) worker keep uploading and downloading memory files while never deleting any from the store, choose `"disabled"`. Left at its default, `"enabled"`, the worker does delete, though only once a subsequent sync shows the file remains absent. Between the two sits `"log_only"`, an audit mode that runs those checks and records the would-be deletions. In Go the unset zero value is `environments.MemorySyncDeletionsEnabled`, with `environments.MemorySyncDeletionsLogOnly` and a `Disabled` variant as alternatives. The `EnvironmentWorker` option is `memory_sync_deletions` in Python, `memorySyncDeletions` in TypeScript and `MemorySyncDeletions` in Go.